**Questions and answers: the Udemy Business plugin for Claude**

*Where is the plugin listed, and how is it summarized?*
It appears in the Claude plugin marketplace at claude.com/marketplace/plugins/udemy-business. The one-line summary under its name reads "Search and explore skill-building resources," and the page lets a visitor add it to Claude.

*What is Udemy Business MCP?*
That is the name Udemy's description gives the integration. According to Udemy, Udemy Business MCP brings "our comprehensive AI-powered skills development platform directly into your AI tools."

*Who is it for?*
Employees are the users that Udemy names. In Udemy's account, they find and open expertly curated courses by way of personalized search and recommendations.

*What benefit does Udemy claim?*
Udemy says the result is "just-in-time learning in the flow of work with enterprise-grade security and scalability."

*How many tools does the plugin provide, and what are they called?*
There are five: `search_courses`, `search_learning_paths`, `search_lectures`, `search_labs` and `get_course_curriculum`.

*Are courses the only kind of resource the tools cover?*
No. Two tool names refer to courses, `search_courses` and `get_course_curriculum`, while the other three refer to learning paths, lectures and labs.

*Which of the tools is not named as a search?*
Only `get_course_curriculum`. The remaining four names all start with `search_`.